**Anthropic calls MCP the layer that "compounds." Does that mean my server improves even if I don't touch it?**

Yes, that is the argument in Anthropic's April 22, 2026 post on building agents with MCP (Model Context Protocol). As production agents move to the cloud, Anthropic says, MCP becomes the critical layer and the one that compounds. A remote MCP server already reaches every compatible client in any deployment environment, and the protocol handles auth, interactivity and rich semantics. The compounding depends on the ecosystem growing: as more clients adopt the spec and more extensions land in it, the same server becomes more capable without its builder shipping anything new.